Card messages for a florist's online orders come from Claude through a small script that authenticates with an Amazon Bedrock API key. The developer plans to point it at Claude Platform on AWS, the Anthropic-operated service reached through an AWS account, and to keep the key and headers untouched.

Both need attention. First, Claude Platform on AWS requires the `anthropic-workspace-id` header on inference and resource requests. That header doesn't apply on Bedrock, so code coming from either `bedrock-mantle` or `bedrock-runtime` won't have it, and the florist's script has to start sending it.

Second, the Bedrock key has to be replaced. A script that authenticates by key needs a new Claude Platform on AWS API key, together with the IAM permissions to use that key. If the developer would prefer not to use a key, SigV4 request signing with AWS IAM remains a supported authentication method.